**Is there a conversation ID I forgot to pass to the Claude Messages API?**

*With other chat services I send only the newest user line. Does the Messages API work that way, or am I missing a setting?*

You aren't missing one. The Messages API is stateless by default, meaning that it doesn't carry one request's turns into the next. Every request lists the entire conversation so far in `messages`, including the earlier `user` and `assistant` turns.

One feature changes this: message threads, currently in beta. With a thread, the API can hold the conversation, and later requests contain just the new messages. Treat that as a convenience and not as storage. Threads are best-effort and short-lived, so your application continues to keep the complete conversation even when it uses them.